**How to assign a cost code to a claude.ai project with the Python SDK**

A project tag is a label on a claude.ai project, made of a tag key (the category, such as `cost_code`) and a value (the code, such as `CC-4410`). The Admin API endpoints for project tags are in beta for eligible Claude Enterprise organizations. The SDK sends the `ce-project-tags-2026-10-09` beta header for you, and the writes below need an Enterprise Admin API key with the `write:project_tags` scope, which the code reads from the `ANTHROPIC_API_KEY` environment variable.

1. **Put the value on the list if it is needed.** A tag key whose `allow_any_value` field is `false` accepts only listed values. When your code is missing from that list, add it, passing the tag key's ID. You get back a `project_tag_value` object with the fields `project_tag_key_id`, `value`, `created_at` and `archived_at`.
2. **Set the tag.** This call identifies each tag key by its name, not by its `tkey_` ID. It returns a `project_tags` object holding `claude_project_id` and a `tags` map of everything the project now carries.

```python
client = anthropic.Anthropic()

client.beta.organization.apps.project_tag_keys.values.create(
    "tkey_011CApj74oBi3YEPAowfXi4W",
    value="CC-4410",
)

project_tags = client.beta.organization.apps.projects.tags.update(
    "claude_proj_01KGp4eZNug9ri4kE35RSppq",
    tags={"cost_code": "CC-4410", "team": "research"},
)
```

Timing matters: run these steps before anyone begins work in the project. Reports attribute usage to a tag only from the moment the tag is set.

Choose the wording of values with care as well. Tag key names and values are visible to every member of the organization, so nothing sensitive belongs in them.